**Decision guide: what to do when a miniprotein design leaves a Binder Gauntlet reference range**

Binder Gauntlet's back-tests page, `backtests.md` in the anthropics/life-sciences GitHub repository, lists computed developability ranges for 24 public proteins, including 16 that are marketed or clinical-stage, so that a de novo design dossier has something to be read against. Leaving a range prompts a look and settles nothing, and the 16 survivors validate no threshold. The response depends on which descriptor is involved.

**Is the design outside on the favourable side?** Less hydrophobic surface or fewer liability motifs than any reference counts as outside, yet on such rows that direction is the favourable one.

**Is it beyond every reference on charge density?** Look closely if the fraction of charged residues (D, E, K, R) or the size of a charged surface region passes all the references. Across the panel, the fraction spans 0.13 to 0.34, and among the 18 references with a structure, the largest positive region reaches 687 Å² and the largest negative region 582 Å². In antibodies, large charged patches are a recognised warning of non-specificity and clearance. Whether that holds for miniproteins is untested.

**Does a labile motif sit in the predicted interface?** An Asn-Gly, Asn-Ser, Asp-Gly or Asp-Ser site there carries a modification risk that touches binding. The 15 references with a complex structure had 31 such sites, and 4 of them (13%) were in the interface. Put these sites first in line for stress testing, or remove them by design while that is still cheap.

**Is the instability index above 40?** Show the number, because reviewers ask for it, but do not act on it. Ten of the sixteen marketed or clinical references exceeded that textbook cut-off, with values for the group ranging from 11.5 to 65.1.